**Is `updated_at` in the list response exact?**

*Quick one: Compliance API, local sessions. Treating it as the true last activity.*

Not on the list endpoint. In `GET /v1/compliance/apps/sessions/local`, which lists Claude Enterprise sessions running on users' machines, `updated_at` is a lower bound. It can momentarily trail the real last activity when a session is still active at a page boundary or at the upper end of a `created_at` window. New calls also take a short processing delay to become queryable.

When the precise value matters, go to the session itself. Both of these always reflect the exact latest retained call:

```
GET /v1/compliance/apps/sessions/local/{session_id}
GET /v1/compliance/apps/sessions/local/{session_id}/messages
```